Marta runs a small folk music festival and already sells her tickets through Ticket Tailor. She uses Claude for much of her planning and wonders whether her ticketing can be reached from there too.

Ticket Tailor is a plugin listed in the Claude marketplace, at claude.com/marketplace/plugins/ticket-tailor. Its listing describes it as an "event platform for managing tickets, orders & more". That description matches the work Marta has in mind, since tickets and orders make up most of her festival admin.

To get it, she opens the Ticket Tailor page in the Claude marketplace and selects "Add to Claude", a link that opens in a new tab. The same page names the tools that the plugin provides, so she can read through them before adding it.